`always_awake`, shown as **Always awake** in claude.ai, is a Claude Tag reply mode, meaning a value for how Claude takes part in a Slack channel. Claude acts as it does under `automatic` (**Respond automatically**): it reads the channel and replies when it can help. The one difference is that `automatic` lets Claude stop reading a quiet or busy channel on its own, and `always_awake` doesn't. The mode might not be available in a given channel. It's set through `reply_mode` in the Claude Tag API, a beta for Claude Enterprise organizations only.